# Decision guide: which Claude Code model feature do you want to switch off?

Four Claude Code environment variables each turn off one model-related feature when set to `1`. Pick by the outcome you need.

**You want sessions kept off the 1M context window.** Choose `CLAUDE_CODE_DISABLE_1M_CONTEXT`. The `[1m]` model variants disappear from the model picker, and models that normally run with the 1M window are held to a 200K window. It is useful in enterprise environments that have compliance requirements.

**You want a fixed thinking budget.** Choose `CLAUDE_CODE_DISABLE_ADAPTIVE_THINKING`, provided the model is Opus 4.6 or Sonnet 4.6. On those two models it disables adaptive reasoning and falls back to the fixed budget that `MAX_THINKING_TOKENS` controls. Fable models, Sonnet 5 and later, Haiku 5.5, and Opus 4.7 and later always use adaptive reasoning, so the variable does nothing for them.

**You want no advisor tool.** Choose `CLAUDE_CODE_DISABLE_ADVISOR_TOOL`. It makes the `/advisor` command unavailable and causes any configured `advisorModel` to be ignored. Scripts that pass `--advisor` need no edits, because the flag is still accepted and simply has no effect.

**You want no requests spent on subagent progress summaries.** Choose `CLAUDE_CODE_DISABLE_AGENT_PROGRESS_SUMMARIES`, on Claude Code v2.1.318 or later. It stops the requests that produce lines such as "Running auth module tests", which carry `query_source` set to `agent_summary` in the API request event. Subagents carry on working. The variable overrides `agentProgressSummaries`, so an Agent SDK app that passes `true` receives subagents' `task_progress` events without the `summary` field.

Any combination can go under the `env` key of a settings file:

```json
{
  "env": {
    "CLAUDE_CODE_DISABLE_1M_CONTEXT": "1",
    "CLAUDE_CODE_DISABLE_ADVISOR_TOOL": "1"
  }
}
```